If you plan to pick a delegated task up again later in Claude Code, the choice of subagent matters. Delegate it to a custom subagent or to `general-purpose`. Claude normally gets an agent ID back when a subagent finishes, but two built-in agents, Explore and Plan, may end their run without handing over an ID that Claude could use for resuming.